**Design note: interface, bot logic and context size in a Claude support app**

*Layers.* Anthropic's example insurance assistant, running on `claude-opus-5-6`, separates its screen from its API calls. A `main()` function in `app.py` builds a Streamlit chat page, started with `streamlit run app.py`. The `ChatBot` class encapsulates the Anthropic SDK interactions. A team working outside Python can port `ChatBot` to its own language, but the Streamlit layer does not travel with it, since Streamlit is a Python framework.

*One turn in the interface.* With `chatbot` as an instance of `ChatBot`, new input is handled like this:

```python
if user_msg := st.chat_input("Type your message here..."):
    st.chat_message("user").markdown(user_msg)

    with st.chat_message("assistant"):
        with st.spinner("Eva is thinking..."):
            response_placeholder = st.empty()
            full_response = chatbot.process_user_input(user_msg)
            response_placeholder.markdown(full_response)
```

The customer's message is shown first. A spinner runs in the assistant bubble while `process_user_input` works, and the finished reply is written into the slot reserved by `st.empty()`.

*What can lengthen the wait.* Slower responses are one possible result of sending large amounts of static and dynamic context with every prompt. High costs and reaching context window limits are the others.

*Remedy for large context.* Retrieval Augmented Generation (RAG) can improve performance and efficiency in this case. An embedding model (Voyage AI by MongoDB is one provider) converts the bot's information into vector representations. For each customer query, the system dynamically retrieves the relevant parts and leaves the rest out of the prompt, which yields a more scalable and responsive design.